A wedding-photography studio wants an activity feed that shows when its shot-list agent adds a note about a venue, changes one or removes one. The developer's first design compares nightly dumps and guesses which of the three happened.

The agent runs on Claude Managed Agents and keeps its notes in a memory store (public beta), where each note is a memory, a single text file. Guessing is unnecessary, because every mutation of a memory produces a memory version. A version has an ID beginning with `memver_`, is scoped to its memory, and is an immutable snapshot. Its `operation` field carries one of three values: `created` for a new memory, `modified` for a changed one, and `deleted` for a removed one. Deletions therefore leave a record just as edits do. The feed maps those three values onto "added", "changed" and "removed".